For an agent in Claude Managed Agents to call GitHub MCP tools such as `create_pull_request`, its definition has to say where the server is and also include that server's tools. In the Python SDK these are two entries passed to `client.beta.agents.create`, joined by the shared name `github`. The location is declared in `mcp_servers`, and the tools are included through an `mcp_toolset` item in `tools`:

```python
mcp_servers=[
    {"type": "url", "name": "github", "url": "https://api.githubcopilot.com/mcp/"},
],
tools=[
    {"type": "mcp_toolset", "mcp_server_name": "github"},
],
```

The server's OAuth credential is attached later, through a vault at session creation.